A computational biologist in a consortium must combine single-cell datasets produced in three separate experiments. When merged, the cells group by experiment, and he needs them comparable without erasing real biological differences.

Batch correction is designed for this. It removes technical batch effects while preserving biology. The scverse QC guidelines included in the single-cell-rna-qc skill of Anthropic's bio-research plugin recommend it when integrating data from multiple batches or experiments, and they name Harmony, scVI and ComBat as tools. The step is listed as an advanced consideration that the skill's QC workflow does not include, so he picks one of the three and applies it separately. The guidelines also describe a visual hint available during QC: vertical stratification in the scatter plot of counts against mitochondrial percentage may indicate batch effects.